**Q: I corrected a typo in `config.yaml` for my MCP tunnel proxy on Claude Platform, saved it, and it still says `no route for host`. Doesn't it pick up edits on its own?**

Saving the file isn't enough. Editing `config.yaml` without restarting the proxy is one of the two causes of `no route for host` in MCP tunnels on Claude Platform (research preview). The other cause is a `tunnel_domain` value that doesn't match the domain assigned to your tunnel.

Handle both in one pass. Open the tunnel detail page, copy the exact domain shown there into `tunnel_domain`, and then restart the proxy:

```bash
docker compose restart mcp-proxy
```